One situation in a Claude Enterprise MCP tunnel leak check has the Owner leave every certificate unrevoked and contact your Anthropic account team, while token checks still go ahead. It arises when a certificate authority (CA) is left over, for example from a failed replacement or from going back to the old CA, a running proxy might still serve it, and its fingerprint was never recorded. All three must hold. This is the allowance for a CA with no record, and it explains one certificate.